The agents and plugins in anthropics/financial-services are reference templates, intended to be tuned to how a firm works. A firm can point `.mcp.json` at its own data providers and internal systems, and add its terminology, processes and formatting standards to skill files. The `/ppt-template` command teaches Claude the firm's branded PowerPoint layouts. Editing `agents/<slug>.md` adjusts an agent's scope to match how the team runs the workflow, and copying the structure extends coverage to workflows the repository does not include.